**Q: Claude Code and Computer Use seem like totally different things to me, one for code and one for clicking around a screen. Do they actually run the same way underneath?**

They share the same style of execution. Both rely heavily on tools, and both run those tools in loops until they reach the success criteria for the task or hit an error.

What differs is the kind of tool call. Claude Code's calls include reading files, updating files and running tests. Computer Use's calls have actions such as `screenshot`, `left_click` and `type`. In either case the agent doesn't stop after a single call: it looks at the result and continues with another one until the task succeeds or an error occurs.